**Surely Claude traces need an AI-only tool, not a general observability vendor?**

That isn't a requirement. Claude's traces use OpenTelemetry, a vendor-neutral standard that most observability platforms support, and they are meant to be viewed in the platform you already run. Datadog, Dynatrace, New Relic and Honeycomb are all partners for receiving them. Datadog offers AI-powered observability and security, Dynatrace is observability built for the age of AI, New Relic is an intelligent observability platform, and Honeycomb is an observability platform for the new shape of software.

Once traces from the Claude API or the Anthropic SDK arrive there, you can debug failed or slow requests, follow token spend and latency, and see each request inside your application's own traces.